**.NET question. I added `Anthropic.Mcp` to my project and expected it to include an MCP client. Did I misunderstand what it's for?**

Slightly. In C#, `Anthropic.Mcp` is the separate package that holds Anthropic's client-side MCP helpers, the functions that convert Model Context Protocol objects into Claude API types. The MCP client itself comes from a different package, the official `ModelContextProtocol` package on NuGet. Add both:

```bash
dotnet add package Anthropic.Mcp
dotnet add package ModelContextProtocol
```

You connect to the server with the client from `ModelContextProtocol`, then use helpers such as `BetaMcp.ListToolsAsync(mcpClient)` to turn the server's tools into Claude API tools.